"This tool call was stopped before it finished. Its outcome is unknown." is the failed result that Anthropic's Python loop for async tools (Claude Messages API) writes on exit for each call still running, even after a failure. Calls that just finished get their real results from `take_finished(0)`, a helper that collects without waiting. No request is sent, and the results matter if the saved conversation is sent again. Each slow tool needs a time limit and must stop on the `stop` event, child processes included.

```python
finally:
    unsent = take_finished(0)
    for tool_use_id in running:
        content = f"{packages[tool_use_id]}: This tool call was stopped before it finished. Its outcome is unknown."
        unsent.append({"type": "tool_result", "tool_use_id": tool_use_id, "content": content, "status": "failed"})
```